**Documents plugin for Claude Code (retired)**

The Documents plugin is a retired plugin whose tools have names matching `doc_*`. Claude Code 2.1.359, released January 5, 2027, removed support for it. From that version on, Claude Code no longer ran the plugin's `doc_*` tools, and anyone who still has the plugin installed can uninstall it.